The owner of a catering company has a long staff list in QuickBooks Payroll, with servers who also bartend and a few people not currently working. He wants nobody overpaid, underpaid or missed.

The payroll-prep skill in Anthropic's Small Business plugin names three things Claude must get right on QuickBooks Payroll:

- **Employment status and the active flag are separate fields.** Someone flagged active can still be not-on-payroll or on paid leave, so Claude reads both before including anyone.
- **One employee can carry many pay rates.** Most sit at zero hours. Claude totals from the rate with hours against it, not the first one returned.
- **The roster comes in pages.** Claude reads every page before totaling, because a partial roster silently shorts whoever fell off the end.